The vision capability of Apple's Foundation Models framework is declared by any Claude model whose capabilities include image input, when that model is used through the beta Claude for Foundation Models Swift package. You pass image content with the framework's standard session API. Conversion to the Claude API's image format is handled by the package.